Drafting responses that sound like each account executive (AE), and classifying the intent behind incoming messages, are the two tasks OpusClip set for an agent that triages inbound campaign replies. OpusClip, an AI video clipping platform, listed this agent among the proactive use cases its B2B revenue team was building toward after creating its on-demand go-to-market workflows with Claude Code. The other two were a pre-call research agent and an account-health watcher.